**Getting a web form filled without leaving the desktop app**

An event planner works out a venue request with Claude in the Claude Desktop app. Then she switches to her browser and retypes every answer into the venue's online inquiry form, flipping back and forth between windows.

Connecting Claude in Chrome, the browser extension for paid Claude plans, to Claude Desktop removes that step. The connection covers Chat, Claude Cowork, and Claude Code. When a chat, task, or session touches a website, Claude can open the browser directly in Chrome and do the work there. It clicks, types, and fills out forms the way a person would, and she doesn't have to switch windows.

She turns on the Claude in Chrome connector under Settings in the desktop app, then enables it manually for each conversation, since it is disabled by default. Browser actions remain risky, so she should read "Use Claude in Chrome safely" first.